The Claude Tag Jira & Confluence connector works by calling the HTTP APIs of Jira and Confluence. It is neither an MCP server nor the personal claude.ai connector of any member. Claude also has to know how to make those API calls, so the connector should be paired with plugins that cover Jira and Confluence. An admin adds the plugins on the Claude Tag **Skills and plugins** tab.